If you want to keep most of your claude.ai connectors in Claude Code but shut out one of them, `disableClaudeAiConnectors` is too broad, because it switches off every connector that Claude Code fetches itself. Use the connector's display name instead. For the Slack connector, that name is `"claude.ai Slack"`, and it goes in a `serverName` entry of the MCP denylist, `deniedMcpServers`:

```json
{ "deniedMcpServers": [ { "serverName": "claude.ai Slack" } ] }
```